**My agent has a custom tool. When should my listener stop reading?**

*Self-hosted Claude Managed Agents, Python SDK. I planned to build on the first example in the hosted Session event stream guide.*

Pick a different base. That example closes the stream at any pause, including a pause for a tool call that only your code can answer. Break on `session.status_idle` only when `stop_reason.type` isn't `requires_action`, the value that marks a pause for a tool call:

```python
with client.beta.sessions.events.stream(session_id) as stream:
    # send your user.message here, after the stream opens
    for event in stream:
        match event.type:
            case "session.status_idle":
                if event.stop_reason.type != "requires_action":
                    break
            case "session.status_terminated":
                break
```

Add your handling for custom tool calls and confirmations to this loop. It doesn't reconnect, and the server can close a stream after 10 minutes with no events.